A developer profiling her WPF video app finds that frames are encoded as an image file in memory just to get them on screen. She wants a quicker route, and she also notices that the error placeholder picture has no words on it.

The Zoom plugin's Windows Video SDK guide, in Anthropic's knowledge-work-plugins repository, covers both in its review of ZoomVideoSDK.WPF. It rates the `MemoryStream` PNG conversion a medium-severity issue and recommends `Imaging.CreateBitmapSourceFromHBitmap` for speed. Its fix takes `hBitmap` from `bitmap.GetHbitmap()`, freezes the result, and calls `DeleteObject(hBitmap)` in a `finally` block to prevent a GDI handle leak.

```csharp
var source = System.Windows.Interop.Imaging.CreateBitmapSourceFromHBitmap(
    hBitmap,
    IntPtr.Zero,
    Int32Rect.Empty,
    BitmapSizeOptions.FromEmptyOptions());
source.Freeze();
```

At info level, the review notes that the `WriteableBitmap` error bitmap draws no text and suggests considering `DrawingContext`.